Having a zero-retention arrangement does not prove that every model falls under it on Claude Platform on AWS. Claude Opus 5.6 and the other Covered Models carry a 30-day data retention requirement, lifted only for organizations that qualify. The platform's retention policy matches the first-party Claude API's. The arrangement itself, Zero Data Retention (ZDR), is obtained by asking the organization's Anthropic account representative to enable it.